**Q: My Zoom embed has problems that seem to sit around the SDK: signatures, weak devices, general troubleshooting. Where does the Zoom plugin's Meeting SDK skill send me for those?**

The `build-zoom-meeting-sdk-app` skill, in the Zoom plugin of anthropics/knowledge-work-plugins, gives three pointers. For help with OAuth or signatures, it refers you to the `zoom-oauth` skill, which covers authentication flows.

For pre-join diagnostics on the web, it points to the `probe-sdk` skill, to be used before Meeting SDK init/join so that low-readiness devices and networks are gated. And for a fast start on troubleshooting, it recommends its own 5-Minute Runbook, the file `RUNBOOK.md`, before any deep debugging.